# Walkthrough: tracing a company-wide channel in Python

A company announcements channel is shared with a whole Slack Enterprise Grid, which is several workspaces under one company. This walkthrough uses the Python SDK with the Claude Tag API (beta, Claude Enterprise organizations only) and an Enterprise Admin API key in `ANTHROPIC_API_KEY`.

```python
import anthropic

client = anthropic.Anthropic()

channel = client.beta.organization.claude_tag.slack_channels.retrieve(
    "slch_011CZkZmRt4vNq8sHbYw2KdX"
)

print(channel.slack.workspace_id)
print(channel.slack.channel_id)
```

**Step 1: inspect the first value.** Suppose it starts with `E`. That is the Grid's Slack org ID, which a Grid-wide channel can be stored under in place of a workspace's ID. Other SDKs spell the field `slack.workspaceId` (Java), `slack.workspaceID` (PHP) and `Slack.WorkspaceID` (C#, Go).

**Step 2: find similar channels.** Call List Slack Channels and pass the org ID as `slack_workspace_id` (Java `slackWorkspaceId`, PHP `slackWorkspaceID`, C# and Go `SlackWorkspaceID`). The response holds the channels stored under the Grid.

**Step 3: follow an inherited setting.** Such a channel inherits whatever an owner stored on the Grid itself. The setting's source is labeled `slack_workspace`, which suggests calling Get Slack Workspace with the source's ID. That call returns `404`. Look in claude.ai for those settings.

**Step 4: save the right key.** Store the two printed values as the record's key, not the `slch_` ID. Removal followed by a new setup, or replacement of the record, changes the `slch_` ID. Slack's own IDs let you filter List Slack Channels and find the channel again.